**I see nothing but `ping` events for a while in the middle of a streamed Claude JSON response. Is the request stuck? Should I kill it after 20 seconds?**

Don't cut it off that early. A stream of Claude structured outputs can go through long pauses, and the Claude API sends `ping` events during them. Seeing pings with no content in between is consistent with such a pause.

Those pings can be 30 seconds apart. An idle timeout, the limit on how long a connection may stay silent, of 20 seconds could fire between two pings and end the stream too soon. Set idle timeouts to a value higher than 30 seconds when you stream structured outputs.